# Case study: a model was chosen, yet Claude was off

An engineering team set a model for its Slack channel and then reported that Claude seemed to be switched off there. Unexplained behavior in a single channel is one of the standard reasons to audit settings with the Claude Tag API, a beta API for Claude Enterprise organizations.

The administrator first needed the channel's `slch_` ID, which comes from a lookup by Slack ID. Had the organization used an Enterprise Grid, the Grid's ID would have been worth trying too. Had nothing turned up, the fallback was to read the channel's workspace with inherited values. The lookup succeeded, so she read the channel with the Python SDK:

```python
import anthropic

client = anthropic.Anthropic()

channel = client.beta.organization.claude_tag.slack_channels.retrieve(
    "slch_011CZkZmRt4vNq8sHbYw2KdX",
    include_inherited=True,
)

print(channel.settings.instructions)
```

Setting `include_inherited` to true makes the read return the settings that apply in the channel, combined from the channel, its workspace and the organization's Slack defaults in claude.ai. The Java and PHP SDKs write the parameter as `includeInherited`, while C# and Go write `IncludeInherited`.

The full response drew on three levels at once. `model` was `claude-opus-5-6` with the source type `slack_channel`, confirming the team's choice. `instructions` was "Be brief." from `slack_default`. `enabled` was `false`, and its source type was `slack_workspace`: the workspace had turned Claude off.

The team then asked who had made that workspace change. The audit read names the level that supplies a value, and the question of who changed a setting belongs to Claude Tag Activity Feed events, so the administrator went there next.